To tell which Claude API traffic the HIPAA eligibility of late-arriving system instructions describes, look at the endpoint and the message role. The endpoint is `/v1/messages`, and the request holds messages with `role: "system"`. A request of that form uses mid-conversation system messages, a Messages API feature available on select models, and the feature is marked eligible for HIPAA.